Tomás is writing the policy for an AWS KMS key that will encrypt one Anthropic workspace's data. He wants the key scoped to that workspace's encryption compartment and needs to know which value goes in the condition. A colleague who set up a similar key on GCP says she never needed one.

Both are right. The Terraform resource `anthropic_beta_workspace`, from the Anthropic Terraform provider, has a read-only attribute `compartment_id`, the identifier for the Workspace's encryption compartment. When you configure an AWS KMS customer-managed encryption key (CMEK) that isn't bound to a user profile, you reference this value in your KMS key-policy condition so the key is scoped to the compartment. On GCP and Azure, Anthropic enforces the compartment binding automatically, so the key configuration there does not need to reference it.

```terraform
output "compartment_id" {
  value = anthropic_beta_workspace.example_beta_workspace.compartment_id
}
```